At the university lab where Kwame looks after the servers, administrator commands on some machines are recorded keystroke by keystroke. He is about to paste an API token on one of those Linux VMs and doesn't want it to land in the recording.

The VM runs the self-hosted Agent Proxy for Claude Code, and the token goes in through a root-owned script that prompts for it and saves it to a file:

```bash
sudo /usr/local/sbin/save-agent-proxy-secret
```

Before running it, Kwame checks `sudo -l`. If the output lists `log_input`, `log_ttyin`, or `LOG_INPUT`, `sudo` can record the token. In that case he signs in as root without `sudo` and runs the script without it. Either way, he works in his own terminal, enters the token only when the script waits for it, and checks that it prints `Saved`.